Chiara's game studio wrote its own Claude Code extension for working with level files, and it sits in a folder in the studio's tools repository. She is now building an automated asset checker and wants it to load that folder from code.

The checker uses the TypeScript Agent SDK, whose `query()` function has a `plugins` option for loading custom plugins from local paths. The option takes an array of `SdkPluginConfig` objects. Its default is `[]`, so it loads nothing until she adds an entry.

```typescript
import { query } from "@anthropic-ai/claude-agent-sdk";

for await (const message of query({
  prompt: "Check the new levels for missing textures",
  options: { plugins: [levelToolsPlugin] },
})) {
  console.log(message);
}
```

In this example `levelToolsPlugin` is the `SdkPluginConfig` that Chiara defines for the studio's local plugin folder. Because the value is an array, she can add further entries for other local plugins.